**Should Verification Portal links go in our welcome email?**

*We were going to create an enrollment link for every new customer's Claude API user profile at signup and drop it into the onboarding email. People can get to it whenever they like, right?*

That plan runs into the link's short life. An enrollment link, which the end customer uses to link their user profile to their Anthropic organization in the Verification Portal, works only until the `expires_at` time in the response. That is about an hour after you create it, so an email read later may hold a dead link.

Create it at the moment the end customer asks for it instead. A button in your product that triggers the create call when clicked is a good fit.